Prompt caching softens the overhead of the Claude advisor tool (beta), whose definition adds about 1,000 prompt tokens to each request. In a multi-turn agent loop with caching on, the definition is billed at the cache-read price after the first request; that price differs by model. A short task that finishes in a single request has no later turns to benefit, so the overhead matters most there.